Midway through an agent-run port, a senior developer spends his afternoons opening failed tests one at a time, and the list is too long to finish. Where should his attention go? Anthropic's best practices for code migrations with Claude Code, published in July 2026, say not to focus on individual failures. Those are the job of the loop, the repeating cycle in which agents implement, review and fix, and fixer agents burn them down. The engineer's attention belongs on the patterns. Jarred Sumner's port of Bun from Zig to Rust gives an example. Thousands of Rust module errors surfaced after fixing cyclic imports that Zig's lazy compilation tolerated, and he fixed the loop by encoding logic to classify which dependence to delete, move, or restructure the boundary.